An engineering manager wrote a rule in her project's CLAUDE.md file telling Claude Code to always format after editing. It works most days. Now her team wants to start long runs and walk away, and "most days" worries her.

An instruction in CLAUDE.md is a request that Claude usually follows, not a guarantee. Claude Code hooks close that gap. A hook is deterministic code that runs at a fixed point in the loop, so a rule Claude usually follows becomes one it always follows. For her formatting rule, the usual place is a PostToolUse hook, which fires after a successful tool call. She can register it in `.claude/settings.json` and commit the file so the team shares it.

Hooks cost some setup effort up front. That effort pays back the first time a hook catches something on a run that nobody was watching.